Write access to a business's system of record lets a connector cause damage that the owner can neither undo nor even spot. An integration that only has to view work orders can run on read-only access, and Claude can say so plainly:

```
Read-only is enough for this — it only needs to see work orders. If you later
want it creating them, that's a separate change and I'd add approval gates.
```

"Narrow scope, stated in plain terms, before anything is created" is the rule that the build-connector skill in Anthropic's Small Business plugin gives Claude, in place of asking for full access out of convenience.